# Before-and-after: limiting repeat classifier runs in Claude Approvals

A repository's Claude Approvals policy file, `.claude/approvals.yml`, started with this enforced rule:

```yaml
  - purpose: "Every change takes one person."
    paths: ["**"]
    verdict: { claude: comments, seats: 1 }
    advisory: [claude/code_review, repo/change_risk]
```

Classifiers under `advisory` run without the rule depending on what they answer, but they can still cost money. Every run of `repo/change_risk`, as of any `repo/` classifier, is billed. For `claude/code_review`, each push can bring a billed review, and that holds even where Code Review is off or configured to review less often.

The revised rule adds a `reuse` condition for each classifier. The conditions read `claude/diff`, a classifier that rates how much the pull request changed since an approval or an earlier answer:

```yaml
  - purpose: "Every change takes one person."
    paths: ["**"]
    verdict: { claude: comments, seats: 1 }
    advisory: [claude/code_review, repo/change_risk]
    reuse:
      claude/code_review: "claude/diff <= same_intent"
      repo/change_risk: "claude/diff <= same_intent"
```

Approvals can now keep an earlier review or answer after a push. The `reuse` conditions have to be in an enforced rule, and the key belongs on every rule that matches the files. A condition that reads `claude/diff` keeps nothing when that classifier gives no answer, and some pushes can still get a new, billed review.

Reading a classifier in an override's `if`, which changes the rule's verdict while it is true, affects timing. The **Claude Approvals** check then normally remains in progress while the run continues, though it can end early when existing approvals meet every verdict still possible. A classifier whose `tools` list `reviewers` rules out the early finish, and with a policy file in a subdirectory it should be listed only under `advisory`. After one classifier is rerun, its earlier answer can count until the replacement arrives.